"Sign out everywhere" is a beta feature on Claude Team and Enterprise plans that ends a member's sign-in sessions right away while leaving them in the organization. It is intended for cases where a member has lost a device or their account may be compromised. The action does not block future access, since the member can sign in again immediately afterward. To keep the person out, also remove them from the organization or from the identity provider.